**Encryption isn't a substitute for blocking a label in Claude**

Keeping content from Claude when its Microsoft Purview sensitivity label applies encryption takes one more step than applying the label. Encryption by itself is not something to depend on for this. For every such label the organization wants blocked, an Owner or Primary Owner selects it and adds it to the list in Organization settings > Data and privacy > "Blocked sensitivity labels." That list drives sensitivity label blocking, which Claude Enterprise plans have in beta.